**Asking one question of many agreements at once**

To put the same questions to a whole stack of agreements, a legal team can attach them and receive a grid in which rows are agreements and columns are questions. A fresh column poses another question to all of them. Answers that carry risk are flagged, and every answer points back to the precise passage behind it. This is Claude's tabular review, a legal artifact (an editable template) in Anthropic's Claude for legal teams.